`fixedEffort:` is an argument of the `ClaudeLanguageModel` initializer in Claude for Foundation Models, the beta Swift package that plugs Claude into Apple's Foundation Models framework. It pins one Claude effort level for every request and overrides the reasoning hints that the framework lets you attach to individual requests. If a request carries no effort at all, the Claude API applies the model's default level, and that default differs by model. Here `auth` is the credential:

```swift
ClaudeLanguageModel(name: .opus5_5, auth: auth, fixedEffort: .xhigh)
```